**Questions and answers on the PubMatic listing in the Claude marketplace**

*What does the listing offer?*
It offers the PubMatic MCP connector, through which Claude handles PubMatic campaigns, deals, reporting, and inventory in response to natural-language requests.

*How does a user work with it?*
The user connects a PubMatic account and then makes requests as conversational prompts. Those prompts can run reporting, troubleshoot and manage deals, and configure inventory. The account's type determines which of the connector's tools are available.

*What falls under catalog and targeting?*
Seven items do: geo-locations, devices, ad sizes, creatives, audiences, products, and deal lists. PubMatic's listing marks this capability for Buyer or Activate Advertiser accounts.

*Is anything provided for Demand Partners?*
Yes. DSP onboarding is the capability labeled for Demand Partner accounts, and it lets them submit two things from Claude, namely their DSP details and their go-live configuration.

*Which tools are named on the listing?*
Four identifiers appear under its Tools heading: `deal_management`, `deal_troubleshooting`, `publisher_reporting`, and `sites_and_adtags`. Two of the four begin with the word "deal", one refers to publisher reporting, and one refers to sites and ad tags.